Vertical dashed lines at earnings dates on a stock price chart depend on an annotation plugin, and that plugin has to be registered with Chart.js ahead of creating any chart. In S&P Global's earnings-preview-beta report template, in the anthropics/financial-services repository, the plugin is loaded from a CDN, becomes available as a global once its script tag loads, and must be registered explicitly. The template's script block already does this with one call:

```js
Chart.register(window['chartjs-plugin-annotation']);
```